Spotify is described in Anthropic's Claude Agent SDK customer case study as the world's most popular audio streaming subscription service. At the time of that case study it served more than 713 million users across 180+ markets. Its catalog gave those users access to over 100 million tracks, 7 million podcast titles and 350,000 audiobooks. The case study covers how the company used the Claude Agent SDK to automate code migrations.